Six practices are recommended for teams that run Claude on GitHub pull requests and issues. Three concern how the workflow is set up: explicit permissions, API keys held in GitHub Secrets, and tool permissions limited to what is needed. The other three concern everyday use: trying the action out in a separate branch, watching token usage, and checking Claude's changes before a merge. All six come from the Best Practices list in the FAQ for Claude Code Action, the GitHub Action published as anthropics/claude-code-action.